**Structure of a typical re-ranking prompt**

A typical re-ranking prompt for Claude, from the Claude Academy course "Claude with Amazon Bedrock", asks Claude to reorder search results. It opens with a task statement, wraps the question in `<user_question>` tags, lists each candidate in a `<document>` tag inside `<documents>` tags, and closes with the instruction.

```
You are tasked with finding the documents most relevant to a user's question.

<user_question>
What happened with INC-2023-Q4-011?
</user_question>

Here are documents that may be relevant:
<documents>
<document>Section 10...</document>
<document>Section 2...</document>
<document>Section 7...</document>
<document>Section 6...</document>
</documents>

Return the 3 most relevant docs, in order of decreasing relevance.
```